Before each quarterly review, an oncology program lead spends days stitching Benchling study results and public data into a report. The head of R&D then reads five such reports and tries to spot patterns across them.

Both are intended users of the Benchling integration in Claude, a remote connector to Benchling R&D platform data. For program leads, it serves the need for automatically generated reports that combine Benchling study results with external context or public data, giving a clear view of progress and next steps. For R&D leaders and executives, it serves the need for portfolio-level insights, used to spot trends across programs and benchmark against public industry data. The company must be a Benchling customer with Benchling AI (Deep Research) and remote MCP enabled for its tenant and with V3 API access, including the AI Agents endpoint.